**QuickDesign skill: does every yes/no question have to go through `AskUserQuestion`?**

No. `AskUserQuestion` is the tool that gives the user a clickable picker in which each option carries a description of its tradeoff, such as cost, quality, time or capability. The confirmation rules of the QuickDesign skill, found in the quickdesign plugin of the anthropics/claude-plugins-community repository, name "Yes/no with no meaningful tradeoff" as a case where Claude should not call that tool. The instruction is short: "just ask." The condition matters, though. The exemption covers yes/no questions that have no meaningful tradeoff. When a gate is a real choice between alternatives, such as model, style or aspect ratio, the same rules tell Claude to call `AskUserQuestion`.